Chris Lu, Co-founder of the go-to-market AI platform Copy.ai, described his company in Anthropic's case study as an early adopter of Claude that had been "significantly impressed with every version Anthropic releases." In his words, "Each version of Claude has delivered more accuracy, speed, and task performance." He added that Copy.ai was, at the time of the case study, using all Claude 3 models: Opus, Sonnet and Haiku.